A language-school platform is retiring last term's quiz agents. Some have timed jobs attached and some have jobs with no timetable. The cleanup script waits for confirmation that each job was shelved, and for a few it waits indefinitely.

In Claude Managed Agents those jobs are deployments, and the `deployment.archived` webhook (beta) depends on how the agent was retired. Archiving an agent archives its deployment and fires the event. Deleting the agent is different:

- A scheduled deployment is archived at its next scheduled run, so the event comes later.
- A deployment without a schedule is not archived automatically, so the script's wait never ends.

The script can archive the agents when it wants the deployments to follow. If it deletes agents, it should archive the deployments directly, which also fires `deployment.archived`.